**Dynamic workflows in Claude Code are scripts, right? So I'd need to write one myself before I can use the feature?**

You don't have to write it yourself. Claude Code offers two starting points for dynamic workflows: run a bundled workflow, or have Claude write one for you. A workflow that Claude writes runs many subagents, which are delegated Claude workers, and verifies their findings against each other.

You're right that a workflow is a script, and that script holds the plan in place of Claude's turn-by-turn judgment. It suits a job that outgrows a handful of subagents, such as cross-checked research or a codebase-wide audit. Running many subagents at once multiplies token usage. Use `/workflows` to follow a run's progress.